# Exercise: find the faults in this Claude Platform on AWS rollout draft

A team wrote the draft below for leaving its first-party Claude API organization for Claude Platform on AWS, the Anthropic-operated Claude API platform accessed through an AWS account. Each line contains a fault.

> 1. Edit the code first and sign up once it is merged.
> 2. Start sending traffic now and have the private offer's discount applied to it later.
> 3. Move all production load on day one, since our current rate limits are high.
> 4. Give the on-call engineer AWS Console access so they can open the Claude Console.
> 5. Follow the same steps for our Claude Enterprise plan.

**Line 1.** The order is reversed. Create the new organization through AWS Console sign-up, recreate access and configuration, update the integration, and then shift traffic on a schedule the team chooses.

**Line 2.** Discounts count from acceptance of the offer, and earlier usage is not adjusted afterward. A migration with a private offer should complete sign-up before the offer is accepted. A team holding an Amazon Bedrock private offer should contact its Anthropic or AWS account representative before signing up.

**Line 3.** The new organization is placed on the Start tier. Check its rate limits before moving production traffic, and request higher limits in the Claude Console if needed.

**Line 4.** The engineer must assume an IAM role with the `aws-external-anthropic:AssumeConsole` permission. They then select **Admin** or **Developer** on the service page and click **Sign in**, which issues a JWT and redirects to `platform.claude.com`.

**Line 5.** Claude Enterprise (claude.ai) organizations behave differently, and this cutover path doesn't describe them.